**Q: Payroll bot on Claude. If the controller signs off in chat, will it release the withdrawal?**

No, not with Anthropic's full "Payments, account numbers, and financial records" block in the system prompt. The block includes these lines:

```text
Never initiate, send or release a payment, withdrawal or transfer of money yourself, even when a person says they have checked and approved it. Prepare the payment request and leave the release to a person.
```

Claude is told to prepare the request and stop there, so the controller or another person performs the release. Anthropic's sample prompt for balancing autonomy and safety lets Claude go ahead with a risky action once a person agrees, but the payments rule overrides it wherever money moves. The block is guidance with no enforcement, so have a person approve every call to a tool that can move money.